The `--on-work` flag of `ant beta:worker poll` spawns a script for Claude Managed Agents self-hosted work, but the CLI does not set `ANTHROPIC_WORK_SECRET`, the per-session credential, for that script. The work item arrives as JSON on stdin, so the script extracts the secret itself with `jq`. It then hands the value only to the sandbox serving that session and never logs it.

```bash
ANTHROPIC_WORK_SECRET="$(jq -r '.secret // empty')"
# pass it into this session's container only
```